An assistant principal is comparing two routes for her staff to use an AI assistant: each teacher signing up alone, or the school setting up accounts for everyone. She is curious whether the terms differ. In Anthropic's Claude for Teachers, which Anthropic describes as "Built with FERPA in mind," each account type has its own terms. FERPA is the US law on student education records. Educator accounts include FERPA-aligned terms. District accounts include school- or district-wide K-12 terms and a data privacy agreement. A teacher who signs up individually as a verified US K-12 teacher therefore has the FERPA-aligned terms, while a school or district that manages accounts centrally gets terms that cover the whole school or district. Anthropic lists both plans as free.